`APIResponse` in the code below is a developer-defined Pydantic model for an API-ready response body. It declares `status`, `data`, `errors` and `metadata`. Passing it as `output_format=APIResponse` to `client.messages.parse()` in the Anthropic Python SDK uses structured outputs, which make Claude's response follow the schema that the class defines.

```python
from pydantic import BaseModel

client = Anthropic()


class Payload(BaseModel):
    message: str


class APIError(BaseModel):
    code: str
    detail: str


class Metadata(BaseModel):
    request_id: str


class APIResponse(BaseModel):
    status: str
    data: Payload
    errors: list[APIError] | None = None
    metadata: Metadata


response = client.messages.parse(
    model="claude-opus-5-6",
    max_tokens=1024,
    output_format=APIResponse,
    messages=[
        {
            "role": "user",
            "content": "Write an API response: request req_2abc3def has an invalid email.",
        }
    ],
)
```